**`npx` and `bunx` in Agent Skills**

`npx` runs npm packages for one-off commands in an Agent Skill, that is, commands written straight into the `SKILL.md` instruction file. It comes bundled with Node.js, so nothing extra is installed. It downloads a package on demand, runs it and caches it, and the form `npx package@version` pins a version. `bunx` ships with Bun and is a drop-in replacement, suitable only when the user's environment has Bun rather than Node.js.

```bash
npx eslint@9 --fix .
npx create-vite@6 my-app
bunx eslint@9 --fix .
```